A new hire at a commercial bakery inherits a script that summarizes staff Claude usage, and it prints only `Not found`. He cannot tell whether the credential or the address is wrong, because the Claude Compliance API returns the identical 404 status, `not_found_error` type and message for an unauthenticated request and for a path that does not exist.

For key-based calls, the checks run in order. First, confirm that the key travels in the `x-api-key` header. Second, confirm that it starts with `sk-ant-api01-` (Compliance Access Key) or `sk-ant-admin01-` (Console Admin API key); a Developer API key (`sk-ant-api03-...`) does not work. If both are right and one path fails while others succeed, compare that path with the Compliance API reference. The Security posture and transparency log endpoints have their own causes for a bare `Not found`.